Reviewing what a subagent has already done and streaming its events are separate calls in Claude Managed Agents (beta). In a multiagent session, each per-subagent event stream is called a session thread. For history, page through `GET /v1/sessions/{session_id}/threads/{thread_id}/events`, the ListThreadEvents operation. For a server-sent events (SSE) stream limited to that thread, open `GET /v1/sessions/{session_id}/threads/{thread_id}/stream`, which goes by the name StreamThreadEvents.